**Replay protection for federated tokens in the Claude API**

An organization can have the jwt-bearer exchange treat each token from a trusted external OIDC identity provider as single-use, based on the token's `jti` claim. This guards against replay, with one limit: an assertion that has no `jti` claim is still accepted, and nothing enforces single use for it. The choice is made per federation issuer, the record of that provider. It is the `check_jti` boolean, an optional body parameter of Update Federation Issuer (beta, `POST /v1/organizations/federation_issuers/{federation_issuer_id}`).